**Annotated terminal log: one evening's Docker Compose upgrade of self-hosted Claude Managed Agents**

An operator is moving a Docker Compose deployment from release 0.14.0 to 0.20.0. Clients have stopped sending messages and the sandboxes are stopped. The rest of the old stack still runs, because the backup needs its database. The terminal is in the old Compose directory, which holds the public backup key `cma-backup.agepub`.

```bash
set -o pipefail
docker compose exec -T postgres sh -c 'pg_dump -U "$POSTGRES_USER" -d "$POSTGRES_DB" -Fc' \
 | age -r "$(cat cma-backup.agepub)" -o cma_server-0.14.0.dump.age
```

*Note 1.* The dump runs inside the `postgres` service. The operator edited only the release number in the file name and typed `$POSTGRES_USER` and `$POSTGRES_DB` literally.

*Note 2.* No file named `cma_server-0.14.0.dump.age` existed beforehand. That matters because the `age` encryption tool overwrites a file that is already there. Had either command printed an error, the backup would have been unusable, and the operator would have fixed the cause and dumped again before going further. Testing the backup is the way to confirm that it loads.

```bash
ls "/srv/cma-0.20.0/compose/.env" && docker compose down
```

*Note 3.* This line also runs in the old directory. The path is the full path of the `compose` directory in the new archive, and `ls` verifies that the new `.env` file is in place before the old stack goes down.

*Note 4.* The `down` command carries no `-v`, an option that deletes the database. The operator keeps that rule after the upgrade too, since the old and new directories operate the same stack and `-v` is destructive in either.

```bash
cd "/srv/cma-0.20.0/compose" && docker compose up --build -d
```

*Note 5.* The last command builds the new stack, starts it, and waits for the server to become healthy. During that wait, the new release migrates the database and then starts the server.